**Docker Compose for an MCP tunnel stack**

Docker Compose installs the tunnel stack (cloudflared and the proxy) for an MCP tunnel on a single host such as a VM, and it suits local testing. For a Kubernetes cluster, use the Anthropic Helm chart instead. Compose also underlies the quickstart, which adds a sample Model Context Protocol (MCP) server; newcomers should run it to get a tunnel working locally before configuring production. MCP tunnels on Claude Platform are in research preview.